**We turned on Unified Claude and already have `chatSessionRetentionDays` configured, so I assume every new conversation is covered. Right?**

Not quite. In Claude Desktop on 3P (third-party deployments), setting `desktopHome` to `standard` turns on Unified Claude, where chats and tasks share one view. A new conversation there can be a task, and the task retention period is the one that covers new conversations that are tasks.

So if you use `chatSessionRetentionDays` under `standard`, set the task retention period as well. This matters even if you never set `desktopHome` yourself, because the app reads `standard` when that key is unset.